# Connector permissions in Claude Enterprise custom roles

A custom role on a Claude Enterprise plan governs two kinds of tooling. Capabilities cover features built into Claude, such as chat and web search. Connector permissions cover the apps and services that the organization has connected, for example Slack, Google Drive, or Jira, and they determine which connectors and which individual tools on them a role can use. The role editor keeps them on a Connectors tab beside the Capabilities and Permissions tabs.

## Scope and levels

A level can be applied to all connectors at once, to a single connector, or to a single tool. The three levels are "Always allow," "Always ask," and "Blocked." Setting a connector to Custom opens up a separate choice for each of its tools.

The two ends of the scale are the simplest. "Always allow" makes every tool on the connector available, and members may then set their personal approval to "Always allow" so that calls run without a confirmation each time. "Blocked" hides the connector or tool entirely, which means that Claude can neither see it nor call it. Between them, "Always ask" leaves tools available with a confirmation per call, although it adds none in Claude Code sessions in Claude Desktop that run locally or over SSH.

## Who is affected

Only members whose role is "Custom" are subject to these settings. A member with the User, Admin, or Owner role sees every connector enabled for the organization, limited by the organization-wide tool policy for each connector. Owners and Admins always see all connectors, whatever any role specifies, because they need to configure them. Blocking Jira on a custom role therefore does nothing for a colleague whose role is User.